Everything at a video-captioning studio lives in one Google Cloud project, and the studio uses Claude Models on Google Cloud (Anthropic managed). An engineer wants Terraform to manage the Claude side and is unsure whether an Anthropic login profile is involved.

It isn't. On this platform the Anthropic Terraform provider (`anthropics/anthropic`, in beta) uses Google Cloud credentials instead of Claude API credentials, and it refuses both `profile` and `organization_id`. The provider block takes three settings, shown here with values from declared variables:

```hcl
provider "anthropic" {
  platform             = "google_cloud"
  google_cloud_project = var.google_cloud_project
  workspace_id         = var.workspace_id
}
```

The engineer should also expect a smaller set of resources than the Claude API offers, and can confirm in the Terraform provider docs which ones are available before planning the rest of the configuration.